Among the accepted fixes for `` `tool_result` blocks must come before other content `` is removing the content outright. In the Claude Messages API, that option applies when the text or image is in a standalone `user` message immediately ahead of a late result, which is an async call's `tool_result` sent after its running result. When the content is still wanted, the alternative is to place it after the results. Leaving the message where it is keeps the 400 error, since consecutive `user` messages are merged.